**Self-test: cache diagnostics in four questions**

Answer each question about cache diagnostics, the feature that compares consecutive Claude requests to explain prompt cache misses, before reading the solution.

**1. A dashboard shows `usage.cache_read_input_tokens` at zero for a conversation that used to read from the cache. Can that field identify the cause?**
No. It shows the drop and gives no hint of what changed. Enable cache diagnostics, which compares the request with its predecessor and reports where the two diverged.

**2. A conversation is just starting, so no earlier response exists. What goes in the request?**
Send the `diagnostics` object with `"previous_message_id": null`. In the Python SDK that is `diagnostics={"previous_message_id": None}`. The null value opts in even though there is nothing to compare yet.

**3. A client reads streaming events directly. Which event should it inspect for the result?**
It should inspect `message_start`, which includes the full `diagnostics` field.

**4. A team uses `claude-sonnet-4-6` on Claude Models on Google Cloud (Anthropic managed). Is the feature available?**
Yes. Cache diagnostics is stable there and on the Claude API, and `claude-sonnet-4-6` is supported. The other Sonnet models are `claude-sonnet-5`, `claude-sonnet-5-5` and `claude-sonnet-5-6`. Haiku support covers `claude-haiku-4-5-20251001` and `claude-haiku-5-5`. Opus support covers `claude-opus-4-5-20251101`, `claude-opus-4-6`, `claude-opus-4-7`, `claude-opus-4-8`, `claude-opus-5`, `claude-opus-5-5` and `claude-opus-5-6`. Fable support covers `claude-fable-5`, `claude-fable-5-1` and `claude-fable-5-2`. Mythos support covers `claude-mythos-preview`, `claude-mythos-5`, `claude-mythos-5-1` and `claude-mythos-5-2`.